**Support ticket: session viewer URL stopped working**

*Customer report.* "I ran the command below for my Claude Managed Agents session and the tab showed `ERR_FILE_NOT_FOUND`. After lunch I pasted the printed URL into the browser and that failed too."

```bash
ant beta:sessions connect sesn_011CZkZAtmR3yMPDzynEDxu7 --web
```

*Reply.* You hit two separate limits. The latest version of `ant` opens the viewer through a redirect file in the system's temporary directory. A browser without access to that directory shows "File not found" or `ERR_FILE_NOT_FOUND`. That failure did not use up the URL, but time did: the URL can be opened a single time, and only within 2 minutes of being printed.

Work through this sequence on the machine where the CLI runs:

1. Within those 2 minutes, paste the URL from the terminal into the address bar.
2. Your window has already passed, so begin here. Press Ctrl+C, rerun with `--no-browser`, which prints a URL without launching a browser, and paste the new one.
3. Should that fail as well, press Ctrl+C and run the command without `--web` to use the terminal view.

```bash
ant beta:sessions connect sesn_011CZkZAtmR3yMPDzynEDxu7 --web --no-browser
```

Once the viewer loads, you can reload that tab, but opening it elsewhere takes another run of the command. Leave the command running, since it hosts the Claude Console's viewer on `127.0.0.1` until Ctrl+C. The page sends its requests to that local `ant` process, which calls the API, and your credentials never leave the CLI. Other machines cannot connect to the server, so a machine with no browser goes directly to step 3. The command needs `ant` 1.32.0 or later.